**Full viewer versus lite report**

The full viewer and the lite report are the two forms of `report.html` in the `/claude-api build-eval` workflow for Claude-powered apps.

- **Full viewer:** includes a Transcripts tab. Clicking into a case displays the system prompt, every tool call and result, and the model's response, alongside the grade and the judge's reasoning.
- **Lite report:** each per-case row links to that case's trace file, where the exchange can be read.

Both let a reviewer read what was graded.